**Q: What happens if I never set `safeguards_storage`? And what if an older workspace won't switch to External Storage?**

A: The result of leaving `inference_data_privacy.safeguards_storage` out of an `anthropic_beta_workspace` configuration depends on whether the workspace is new. A new workspace gets `internal`, meaning that the data Anthropic's safeguards systems retain goes to Anthropic's storage or, on a cloud provider's platform, to that provider's storage. With zero data retention, a new workspace gets `none` instead. An existing workspace keeps the value it already has.

For the second case, the Anthropic Terraform provider's docs say that if an existing Workspace can't change to `external`, the value that sends this data to External Storage, you should create a new Workspace with that storage.